**Auto mode in Claude Cowork reviews actions anyway, so I can let it pay invoices and send emails as me unattended, right?**

That isn't recommended. Auto mode covers all your existing connectors, plugins, the built-in browser, Claude in Chrome, and some Cowork actions like fetching websites. It adds protection that "Skip all approvals" lacks: actions are reviewed before they happen, apart from connector tools you've set to "Always allow." No defense is perfect, though, and no mode replaces your judgment. For work with real consequences, such as money, messages sent as you, or important files, stay close and review what Claude does, or consider switching back to "Manually approve."